**Q: I'd like my Claude Managed Agents agent to be good at spreadsheets and slide decks. Is there something ready-made, and should I just attach everything available?**

Skills cover this. They are filesystem-based, on-demand expertise, added through the agent's `skills[]` array or a mounted GitHub repository. Each `skills[]` entry has a `type` (`anthropic` or `custom`), a `skill_id` and an optional `version`, which is either pinned or `latest`, the default. Anthropic's prebuilt document skills use their short names as `skill_id`: `xlsx`, `docx`, `pptx` and `pdf`.

Attach only what the agent needs, since more skills slow sandbox start. The limit is 500 skills per session, deduplicated across all agents in a multiagent session.